# Worked Example: From EKS Pod Spec to a First Claude API Response

A team runs `inference-worker` on Amazon EKS and authenticates to the Claude API with Workload Identity Federation (WIF), which exchanges a Kubernetes-projected token for an Anthropic access token. The federation issuer, service account, and rule already exist.

The container's `env` block in the Pod spec supplies five variables:

```yaml
env:
  - name: ANTHROPIC_IDENTITY_TOKEN_FILE
    value: /var/run/secrets/anthropic.com/token
  - name: ANTHROPIC_FEDERATION_RULE_ID
    value: fdrl_...
  - name: ANTHROPIC_ORGANIZATION_ID
    value: 00000000-0000-0000-0000-000000000000
  - name: ANTHROPIC_SERVICE_ACCOUNT_ID
    value: svac_...
  - name: ANTHROPIC_WORKSPACE_ID
    value: wrkspc_...
```

Before writing application code, an engineer tests from a shell in the pod. She loads the token with `JWT=$(cat "$ANTHROPIC_IDENTITY_TOKEN_FILE")` and POSTs JSON to `https://api.anthropic.com/v1/oauth/token`. The body sets `grant_type` to `urn:ietf:params:oauth:grant-type:jwt-bearer`, passes the JWT as `assertion`, and includes `federation_rule_id`, `organization_id`, `service_account_id`, and `workspace_id`. The reply shows success: an `access_token` prefixed `sk-ant-oat01-` and an `expires_in` value in seconds.

Because all five variables are present, the Python SDK reads them on its own and the constructor can stay empty:

```python
import anthropic

client = anthropic.Anthropic()

message = client.messages.create(
    model="claude-opus-5-6",
    max_tokens=1024,
    messages=[{"role": "user", "content": "Hello from EKS"}],
)
print(next(block.text for block in message.content if block.type == "text"))
```

The explicit form imports `IdentityTokenFile` and `WorkloadIdentityCredentials` from `anthropic`. It passes `credentials=WorkloadIdentityCredentials(...)` to `anthropic.Anthropic`, with `identity_token_provider=IdentityTokenFile(os.environ["ANTHROPIC_IDENTITY_TOKEN_FILE"])` and the `federation_rule_id`, `organization_id`, `service_account_id`, and `workspace_id` arguments. The SDK gets the identity token from the file and takes care of exchanging and refreshing it.